To expand a training dataset, reach other languages or merge data, a user working in Claude has four options under one plugin. Synthetic domain or general rows can be added, rows can be translated and localized for other languages and countries, compatible datasets can be joined, and export links can be retrieved. All four belong to the Adaption plugin listed in the Claude marketplace.